**Questions and answers on paying for Claude Max**

*What is the price of the Claude Max plan?*
Web subscribers pay $100 per month, and at present there is only a monthly option. App platforms may price Max differently on mobile. Anthropic may change prices and plans at its discretion.

*Can I ask Support for a coupon?*
No. Anthropic's Support team cannot issue one-off discounts or coupons, and the individual plans (Pro, Max and Ultra) have no standard discounted pricing or standing discount available on request.

*Are there ever sales?*
Anthropic occasionally runs limited-time promotions. They are typically announced through official channels, so following Anthropic's official social media accounts or signing up for its newsletter is the recommended way to hear about them.

*Is there a way to use Claude at no cost?*
Yes, through the free version of Claude. Anyone in a supported location can visit claude.ai and sign up using an email address.

*I subscribed through Google Play and was billed the whole price when I upgraded. Did I lose what was left on my old plan?*
No. Google Play subscribers are charged the new plan's full price at the time of the upgrade, and the unused value of the previous plan is converted into extra days on the new plan. As a result, the renewal date falls a few days later than one full month.